Three AWS accounts run a crossword-clue assistant that puzzle publishers license, all calling Claude on Amazon Bedrock. Bartholomew intends to connect them to the company's Anthropic organization in one sitting, using the same clicks for each. One account, however, is meant to have Enterprise Frontier Safeguards.

These links let the accounts send user profile IDs, which attribute requests to end customers. The route depends on the account:

- **Wants Enterprise Frontier Safeguards or zero data retention (ZDR):** always start the link from AWS. The Anthropic account team can explain how.
- **Wants neither:** link it from the Verification Portal, then tell the account team which accounts were linked.

Bartholomew links the two ordinary accounts through the portal, reports them to his account team, and asks how to begin the third from AWS. Sorting this out first matters because he can't unlink an account himself.